An engineering manager at an insurance company is tempted to point an AI coding tool at the firm's entire decades-old codebase and ask for a major rewrite on Monday. A colleague asks how he would start a human hire instead.

That comparison is the conclusion of Anthropic's article on Brendan MacLean, who has spent 17 years onboarding developers to Skyline, the MacCoss Lab's protein analysis software at the University of Washington. Nobody would hand a new hire a 700,000-line codebase and expect results on day one. The usual approach is to find a contained project, walk the person through it, and expand their scope as understanding grows. MacLean learned that the context built with Claude works the same way. He introduced Claude through Claude Code as he would a trainee, "explaining enough to achieve a successful limited project and produce improved context for the next iteration."